An engineer supporting a finance team needs the right number to identify a wallet when setting up merged entries. Her first attempt asked for each wallet's `platform`, and she wants to know what she got wrong.

TRES Finance wallets have no singular `platform` field. They have `platforms`, a list, and `parentPlatform`, a string. The `tres-rollup-rules` skill in the TRES Finance plugin for Claude Code takes its wallet inventory in Step 1 with this GraphQL query:

```graphql
query Wallets { internalAccount { totalCount results { id name identifier parentPlatform platforms balancesCount status } } }
```

The number she needs is the wallet's integer `id`. It becomes the `internalAccountId` of a rollup rule, the rule that consolidates a wallet's repetitive sub-transactions into daily or monthly entries. The query runs through the TRES Finance MCP connector's `execute` tool.